A link checker for a company's engineering blog accepts Anthropic references only when the model name follows the domain directly, as in `www.anthropic.com/claude-...`. It starts rejecting links that an author copied correctly, and the developer needs to know which addresses break the rule.

Four system cards, Anthropic's detailed model documents, have a `/document/` segment after www.anthropic.com:

- https://www.anthropic.com/document/claude-opus-5-6-sonnet-5-6-system-card (Claude Opus 5.6 and Sonnet 5.6)
- https://www.anthropic.com/document/claude-fable-5-2-mythos-5-2-system-card (Claude Fable 5.2 and Mythos 5.2)
- https://www.anthropic.com/document/claude-haiku-5-5-system-card (Claude Haiku 5.5)
- https://www.anthropic.com/document/claude-sonnet-5-5-system-card (Claude Sonnet 5.5)

The version number alone does not decide it. The Claude Opus 5.5 System Card, at https://www.anthropic.com/claude-opus-5-5-system-card, has no such segment even though the other two 5.5 cards do. The checker should accept both forms, and a rule such as "all 5.5 cards use `/document/`" would be wrong.